# Worked example: tightening an AWS trust policy for Claude Tag

An admin connected an AWS role through Claude Tag's federated agent access, with a `sub` condition of `StringLike` on `wimse://identity.anthropic.com/org/<your organization ID>/agent/*`. She now wants a single channel's agent to hold the role, so she confirms that its full subject starts with the organization's **Subject prefix** (`wimse://identity.anthropic.com/org/<your organization ID>/agent/`) and switches to `StringEquals` on that subject.

**Minutes later, a second channel still reaches AWS.** This is expected. AWS credentials are reused for up to an hour for the same agent, and editing the trust policy has no effect on credentials Claude already holds. Claude signs in again when they near expiry, or within about five minutes if AWS keeps returning 403. The same reuse explains why she sees several threads' requests grouped under one CloudTrail session.

**At the next sign-in, the second channel is refused.** CloudTrail logs `AccessDenied` on `AssumeRoleWithWebIdentity`, as intended.

**The permitted channel gets `AccessDenied` too.** She reviews the policy:

| Item | Required |
| :- | :- |
| Condition keys | Start with `identity.anthropic.com/agents:` |
| `aud` | `StringEquals` on `sts.amazonaws.com` |
| `sub` | Matches the token's subject |
| Role | Not deleted or renamed |

The pasted subject had lost its last character, and she corrects it.

Had CloudTrail shown a code other than `AccessDenied` or `InvalidIdentityToken`, she would have looked it up in AWS's STS documentation. With the OIDC identity provider and the trust policy both correct, Claude's token itself is fine.